**Q: Why did Stairwell pick Claude for its security platform?**

Anthropic's case study gives two key advantages behind the cybersecurity company's choice. The first was Claude's ability to process massive amounts of security data. Its large context window, the amount of text the model can take in at one time, let Stairwell analyze more data at once. The second was what the case study calls Claude's natural ability to understand complex technical information without extensive guidance. Stairwell's VP of Engineering, Ben Smith, said the team pasted in API results without describing their schema and got good summaries back. These points reflect Stairwell's experience, and the case study does not name the Claude model version involved.